**I got `AWS default-chain credential resolve timed out` in Claude Code. I'm assuming it's one slow attempt or a stale cache. Does it even retry?**

It does, and it already has. Before showing that error, Claude Code clears its credential cache and tries again. Seeing the message therefore means the AWS default credential provider chain stalled on repeated attempts, not just once.

Look at the chain itself instead. Run `aws sts get-caller-identity` in the same shell with the same `AWS_PROFILE`, and if that command hangs as well, fix the profile. A `credential_process` command that prompts interactively is a frequent reason for the stall.